`AnthropicOkHttpClient.fromEnv()` is the Anthropic Java SDK method that returns an `AnthropicClient` configured from settings outside the code. It reads the system properties `anthropic.apiKey`, `anthropic.authToken` and `anthropic.baseUrl`, or the environment variables `ANTHROPIC_API_KEY`, `ANTHROPIC_AUTH_TOKEN` and `ANTHROPIC_BASE_URL`. Where a property and its matching variable are both set, the system property takes precedence.

```java
import com.anthropic.client.AnthropicClient;
import com.anthropic.client.okhttp.AnthropicOkHttpClient;

AnthropicClient client = AnthropicOkHttpClient.fromEnv();
```